Sam, a freelance developer building a prototype for a catering business, tries an early-access Claude API endpoint using the client's organization. The call is refused, and Sam needs to tell the client exactly which early-access feature their account is missing.

The response is HTTP 400 with the error code `organization_not_enrolled_in_beta`. According to the Claude API beta reference, this means the beta that the endpoint requires is not enabled for the organization. The condition belongs to the organization making the call, which in this case is the client's.

Sam does not have to guess which beta is involved, because the error message names the beta value. That value is what Sam passes along to the client. In code, the `details` field is a `BetaOrganizationNotEnrolledInBetaErrorDetails` object whose `error_code` is `"organization_not_enrolled_in_beta"`.